A hobbyist named Tomás has written a small Model Context Protocol (MCP) server that looks up bird calls. The code is rough, and he has been putting off listing it publicly because he expects a moderator to take it down for not being polished enough.

The official MCP Registry, currently in preview, sets a far more permissive bar than he fears. Its moderation policy takes down only four kinds of thing: illegal content, malware, spam, and servers that are completely broken. A working bird-call server with untidy code fits none of these, so rough edges alone are no reason for removal. What Tomás does need to check is that the server actually functions, because a non-functioning server is one of the four categories that the MCP Registry removes.